Priya runs a support team whose agents, built on Claude Managed Agents, need a place to keep notes that they can read and add to. She wants that place defined in the same Terraform code as the rest of her setup.

The Anthropic Terraform provider, currently in public beta, covers this with the `anthropic_beta_memory_store` resource. It manages a `memory_store`, which is a named container for agent memories, scoped to a workspace. To give an agent access, Priya attaches the store to a session via `resources[]`. That attachment mounts the store as a directory, and the agent can both read from it and write to it.

```terraform
resource "anthropic_beta_memory_store" "example_beta_memory_store" {
  name        = "team-runbooks"
  description = "Runbooks the agent reads before acting and extends with what it learns."
}
```